A CI bot for a web shop told Claude that test job 12 had started, and the reply came back empty. The bot dropped that reply from `messages`. Moments later the job finished, and the developer was about to append a second result block to the same message.

This case falls under async tools on the Claude Messages API, where a call is first answered with a `tool_result` that has `status: "running"`. One message can hold only one result per call, so the running block gets swapped for the final result alone. Keep the job ID in the new text and remove any still-running wording, which could lead Claude to call `wait`, the tool for awaiting results, instead of reporting the outcome. The last message becomes:

```json
{
  "role": "user",
  "content": [
    { "type": "tool_result", "tool_use_id": "toolu_01", "content": "Job 12: 227 passed, 1 failed: test_login" }
  ]
}
```